A reading app for young children asks simple questions about short passages. Its developer pastes each passage into the prompt string and gets correct answers, but nothing shows which sentence an answer came from.

With citations on Claude's Messages API, the passage goes in its own `document` block, next to the question in the user message content. In the Python SDK with `claude-opus-5-6`:

```python
client = anthropic.Anthropic()

response = client.messages.create(
    model="claude-opus-5-6",
    max_tokens=1024,
    messages=[
        {
            "role": "user",
            "content": [
                {
                    "type": "document",
                    "source": {
                        "type": "text",
                        "media_type": "text/plain",
                        "data": "The grass is green. The sky is blue.",
                    },
                    "title": "My Document",
                    "context": "This is a trustworthy document.",
                    "citations": {"enabled": True},
                },
                {"type": "text", "text": "What color is the grass and sky?"},
            ],
        }
    ],
)
print(response)
```

The `source` holds the plain text, and `"citations": {"enabled": True}` turns the feature on. The optional `title` and `context` fields are passed to the model but are not cited from.